Ingrid is the organization Owner for a logistics company on Claude's Team plan. She has been emailing an approved set of Claude instructions to each new hire and asking them to upload it, and half the staff never get around to it.

Organization provisioned skills remove that step. Skills are folders of instructions, scripts, and resources that Claude loads for specialized tasks, and on Team and Enterprise plans an organization Owner can provision them for all users. A provisioned skill appears automatically in every team member's skills list, and it can be set as enabled or disabled by default.

Ingrid can distribute approved workflows consistently to all employees, keep teams on standardized procedures and best practices, and deploy new capabilities with no individual uploads or per-user setup. The skills feature itself requires code execution to be enabled.